Teams that already work in Jira, GitHub or internal databases can link Claude Code, Anthropic's agentic coding tool, to those systems. The connection is made through MCP. How to do this is one of the subjects covered in the scaling portion of Anthropic's one-hour webinar, "Claude Code: Foundations".